"Started the tests of api. They are still running." is the kind of brief message that Claude receives after a loop on the Messages API launches slow work in the background. No test output exists yet, so the loop puts that text in the `content` of a `tool_result` block, adds the `tool_use_id` of the call, and sets `"status": "running"`. With async tools, such a block is called a running result.